Claude Code's `Unable to read managed policy settings.` exit doesn't cover every failure to load an organization's managed settings. In v2.1.285 and later, a read the operating system denied, such as on a root-only file, doesn't produce it; the session starts without that source's policies. A source that can't be parsed also doesn't produce it: Claude Code exits with a different message that names the failed source, `Managed settings document could not be parsed as a JSON object; none of its settings are in effect. Fix or remove it.`